When a firewall-rule auditing agent hits a hard decision, it asks another model for a second opinion before going on. Its developer upgraded the main model from Claude Mythos 5 to Claude Mythos 5.2 and left the consulted model as it was.

This arrangement is the advisor tool, which is in beta. The model doing the work is the executor, and the model it consults is the advisor. A Claude Mythos 5.2 executor needs Claude Mythos 5.2 or Claude Fable 5.2 as its advisor, so the advisor's `model` is a second name to update. Either value works:

```python
model = "claude-mythos-5-2"  # advisor, option 1
model = "claude-fable-5-2"  # advisor, option 2
```

The developer changes both names together. The same two-model limit holds for a Claude Fable 5.2 executor, and a Claude Managed Agents agent with an advisor needs the same update.